**Q: When CI goes red during a `/steward` session, can Claude actually read the logs and retry the job?**

It depends on your code host. In Claude Code, `/ship` and `/steward` start a watch, meaning Claude keeps checking the pull request from your session and works on problems such as failing checks.

On GitHub, Claude reads GitHub Actions logs and re-runs failed jobs.

For GitLab, Bitbucket, and Azure DevOps, Claude reads logs only from GitLab CI/CD, Bitbucket Pipelines, and Azure Pipelines. Re-runs are narrower there: it can re-run some GitLab jobs and Azure builds. If the pull request comes from a fork on those three hosts, Claude can't see its checks at all.